A freelance front-end developer flips on Claude Code's speedier option by hand every morning and wishes it would simply be on. Meanwhile, a team lead at an agency wants the opposite: her developers should choose that option deliberately each time they start work.

Both are talking about fast mode, and Claude Code has a setting for each wish. `fastMode` turns fast mode on for sessions where it's available, so it applies only under that condition. The freelancer adds it to `~/.claude/settings.json`. `fastModePerSessionOptIn` requires developers to turn fast mode on each session, which suits the team lead. Either key can go in any settings file: the user file, the project file `.claude/settings.json`, the local file `.claude/settings.local.json`, or the managed settings an organization deploys.